A doctoral student is checking how well old economic forecasts held up. Her worry is timing: a figure she sees today may have been revised, and she needs to keep track of where it came from and when it was published.

That concern matches research-provenance, one of the skills in the FXMacroData plugin for Claude. Provenance here means the record of a number's origin, and the skill's purpose is to preserve source, revision and publication-time evidence in macroeconomic research. The plugin's listing says to use it when comparing releases, reviewing forecasts or studying historical availability, among other cases. Her project touches all three: she reviews forecasts, sets one release against another, and asks what was available at a given time. The skill is included when FXMacroData is added from the Claude marketplace.